Before anyone in an eligible Claude Enterprise organization notices a difference, an Owner has to select Create tag, found under Organization settings > Organization > Tags. Until that step is taken, nothing changes for the organization. No separate switch has to be flipped first, because the feature involved, Project tags, which labels projects, chats, and sessions with codes the organization already uses, is on automatically for eligible organizations.